**Q: What can students use to back up a claim in the grades 6–8 Argumentation Discussion of `k12-lesson-plan-creation`?**

They use data from the investigation. The science reference of Anthropic's skill requires evidence from the investigation rather than prior knowledge, stating that "I already knew that" is not scientific evidence. During the 15-minute discussion, students defend claims by citing specific data points, not just patterns, and the teacher facilitates argumentation instead of answer sharing. The teacher pushes explicitly toward the crosscutting concept (CCC), asking what the data says about energy and matter, systems, or cause and effect. When the teacher is confirmed to use the OpenSciEd curriculum, the class consensus model or tracking board is also updated as part of the discussion.